A primary owner who wants to link a Claude Console organization to a Claude Enterprise organization, for example to build a Compliance API sandbox, may find the control missing in claude.ai. Four conditions explain its absence: no parent organization, no verified domain, a hybrid deployment, or a parent organization enrolled in Centralized Management. Domain verification is a step in single sign-on (SSO) setup. The control in question is **Merge organizations**, located on the Organization and access page under **Organization settings**.